Registering an application once in the identity provider covers more than command-line access to a self-hosted Claude Managed Agents server. The application created so that developers can log in from a terminal and use the `ant` CLI under their own identity has a second user. Reuse of the registration is not the whole setup, and a separate sign-in setup remains to be completed. That second user is the console on the server, which authenticates people through the terminal login application.